A webhook handler that tracks which third-party credentials still exist in Claude Managed Agents (beta) can watch one credential-level event for deletions. Removing a single credential triggers it. Removing an entire vault, the per-user container for credentials, triggers it once per credential inside, alongside the `vault.deleted` event for the vault: four credentials mean four such events. The event to subscribe to is `vault_credential.deleted`.